Samir builds a study app for nursing students, and his agent runs use nothing stored in S3. Now and then a request pauses and then fails, and he wants to know whether that is expected.

It can be. In Anthropic's beta API, a session with no S3 resource and no S3 skills folder has two requests that can wait for the session's sandbox and fail if it does not start:

```http
POST /anthropic/v1/sessions
POST /anthropic/v1/sessions/{session_id}/events
```

The first is Create Session, when the request includes `initial_events`. The second is Send Events. Samir's code should therefore allow for a wait on both calls and handle a failed response. Sessions with an `s3_mount` or `s3_object` resource behave differently: there the requests do not wait, and they succeed even if the sandbox does not start.